A data scientist at an energy utility has given an AI agent every metric definition, yet it still checks tables in a haphazard order and stops before the analysis is done.

Anthropic's data team distinguishes two kinds of knowledge in its June 3, 2026 article "How Anthropic enables self-service data analytics with Claude." Sources of truth, the reference surfaces an agent consults to navigate the warehouse, are its declarative knowledge: what a metric means. A skill is its procedural knowledge: which sources to consult in what order, how to navigate ambiguous data, and what a finished analysis looks like. In Claude Code, a skill is a folder of markdown the agent reads on demand. The scientist's agent has the first kind of knowledge and lacks the second.